Halfway through configuring a hive-health advisor for beekeepers, a Python developer gets stuck. Her agent definition names the model with one short string, and she cannot see where a request for more effort or quicker output would go.

Claude Managed Agents (beta) accepts two forms of `model` in `client.beta.agents.create`. The shortest is a bare string, which runs at `standard` speed:

```python
model="claude-opus-5-6"
```

A string holds only the model name. To set `speed`, `effort` or `inference_geo`, she replaces it with the config object, where the model name moves into `id` and the settings sit beside it:

```python
model={"id": "claude-opus-5-6", "effort": "high"}
model={"id": "claude-opus-5-6", "inference_geo": "us"}
model={"id": "claude-opus-5-5", "speed": "fast"}
```

If the advisor needs none of those three settings, the bare string is enough. The Python SDK adds the `managed-agents-2026-04-01` beta header to the call automatically.